Availability of the Claude Tag API is narrow: it is a beta, and only Claude Enterprise organizations can use it. Its beta header is `experimental-claude-tag-2026-10-21`. Scripts and Terraform configurations call this API to set how Claude Tag behaves, and together they form an organization's pipeline. An organization that is not on Claude Enterprise has no access to the API.